Someone evaluating language models usually wants the best quality available for a given cost or latency, and a pass rate by itself seldom tells them that. To make the quality-vs-cost and quality-vs-latency tradeoffs visible, an eval report should list pass rate, cost per success and latency together for every compared configuration (arm), with metrics computed so that they describe the model and not the surrounding test rig. This guidance comes from `audit.md`, the checklist Claude follows in the eval-audit-and-sweep skill of Anthropic's "Picking the Right Model" workshop (repository anthropics/cwc-workshops).